**Which FinOps or cost tools connect to Claude API spend out of the box? Forecasting matters more to us than tracing.**

For forecasting, look at CloudZero, a cloud intelligence platform for tracking and forecasting costs. It is one of four cost-focused partners with ready-to-use integrations for Claude API usage and cost, none of which require you to write custom code.

Harness is a FinOps platform for cloud and AI cost management. Vantage is also a FinOps platform, aimed at LLM cost and usage observability. Tempo does a narrower job: it attributes usage and cost to Jira work items, which suits teams that want spend tied to tracked work.